A logistics startup has an agent that summarizes shipment delays every morning. Its ops dashboard shows whether that recurring job is on or off, and the developer keeps the indicator fresh with a script that asks the API for the job's state every thirty seconds.

That loop can go. The job is a scheduled deployment in Claude Managed Agents (beta), meaning an agent that starts sessions on a cron schedule. Every lifecycle change of a deployment emits a webhook event: one when it is paused, one when it is unpaused, and one when it is archived. The dashboard backend can receive those webhooks and update the indicator when an event arrives, with no polling. The events are listed in the **Deployment events** tab of the supported webhook event types. The outcome of each scheduled run is also delivered by webhook, listed under **Deployment run events**.